Reporting a problem or sharing feedback during the research preview doesn't require leaving the conversation. Describe what happened in plain words, right in the chat where you message the agent. Claude Duet, the proactive agent you are talking to, then passes that report along to the Claude Duet team. The same route works for general feedback and for specific issues.